**Q: For a Windows bot that joins Zoom meetings outside our account, ZAK is the recommended token, right?**

No, the recommended one for bots is the App Privilege Token (OBF). The zoom-meeting-sdk-windows skill in the partner-built Zoom plugin (anthropics/knowledge-work-plugins) says to pass it as `app_privilege_token` in JoinParam. The ZAK token (Zoom Access Key) is also on the skill's list of options, as is the On Behalf Token, but only the App Privilege Token is marked as recommended for bots. The choice matters because of a rule the skill describes for the Zoom Meeting SDK: beginning March 2, 2026, apps joining meetings outside their account must be authorized with one of those three tokens.